`/mcp` and `claude mcp list` in Claude Code leave out any previously configured MCP server that organization policy blocks at startup. The server is simply absent from both, and nothing tells the user that a restriction caused it. For that reason, an administrator rolling out a new MCP restriction should let the affected users know which servers it blocks.